A privacy counsel at a software company has time for one or two commentary feeds each morning and wants ones that are not mostly noise. In Anthropic's claude-for-legal repository, the Regulatory Source Catalog for the regulatory-legal plugin's reg-feed-watcher skill points first to the IAPP Daily Dashboard at `https://iapp.org/rss/daily-dashboard/`. This curated RSS feed carries global privacy and AI governance news and needs no authentication, though some items are paywalled. The catalog rates it "Highest signal-to-noise for privacy teams." For privacy commentary, state law trackers and reports, it also lists the Future of Privacy Forum's WordPress RSS feed at `https://fpf.org/feed/`, which is open as well. Both are secondary sources, so their items count as leads to trace back to the regulator. The URLs were verified as of May 2026 and may change.